`message_delta` answers two questions near the end of a Claude API stream: why generation stopped, and what the token usage was. A raw HTTP client sees it as a Server-Sent Event (SSE) like this one:

```
event: message_delta
data: {"type":"message_delta","delta":{"stop_reason":"end_turn"},"usage":{"output_tokens":12}}
```

The two values live in sibling objects. `stop_reason`, here `end_turn`, is nested in `delta`. `output_tokens`, here 12, is nested in `usage`. Neither field sits at the top level of the payload beside `type`.